The token provider you hand to an Anthropic SDK for Workload Identity Federation (WIF) gets called more than once. Google identity tokens expire after roughly 1 hour, so ahead of expiry the SDK invokes the provider again and repeats the exchange for a Claude API access token without any action from your code. On Google Cloud, write the provider so that it returns a fresh identity token from the metadata server. In the Python SDK it is passed as `identity_token_provider`.